An enrollment object (`BetaAcademyEnrollment`) is one element of the `data` array returned by the Claude API's beta List Academy Enrollments endpoint. It has nine fields: `id`, `actor`, `badge_issued_at`, `course_id`, `course_title`, `created_at`, `status`, `type` and `updated_at`. Together they describe a member's progress in one Claude Academy course. The endpoint, `GET /v1/organizations/academy/enrollments`, accepts an Admin API key with the `read:academy` scope. It is available only to Claude Enterprise organizations, not to Claude Platform (Claude Console) organizations or organizations with HIPAA readiness enabled.